**Q: My harness rewrites older turns before each Claude API call. I've always assumed that history is mine to edit freely. Does preserved thinking change that?**

It can. Preserved thinking on Claude Platform has prefix checks, which examine certain edits to earlier conversation turns on certain models. Two details depend on the model you call: whether the checks apply, and what a failed check does. A failed check has two outcomes to handle, so a harness that targets several models should be ready for both. Compare the edits your harness makes with Anthropic's prefix checks documentation, which states which edits are checked, on which models, what failure does on each, and how to handle the two outcomes.